On a fintech platform team that uses Claude Code through Bedrock, Jonas pinned a single Opus version, meaning he fixed it with a setting. Now developers report seeing older versions in the model menu, and he wants a list of his own choosing.

This comes from Claude Code 2.1.345, which changed `/model` on Bedrock and Vertex to also list versions older than one pinned with a setting such as `ANTHROPIC_DEFAULT_OPUS_MODEL`. To set his own list, Jonas uses `modelPicker`.

While he reviews the configuration, he may meet two warnings that the same release added on Bedrock and Vertex. One appears when the region settings don't fit the model. The other appears when only some of the model settings have `[1m]`. Either one tells Jonas which part of his setup to check.